**Version drift in the Flutter Zoom Video SDK**

The GitHub repository anthropics/knowledge-work-plugins contains a partner-built Zoom plugin, a Claude plugin for planning, building and debugging Zoom integrations. Among its references for the Zoom Video SDK on Flutter is a troubleshooting page titled Version Drift. Its central warning reads: "Flutter wrapper, native SDKs, and docs can drift independently." Three things are named in that sentence: the Flutter wrapper, the native SDKs, and the documentation. Each can change without the other two changing with it, so agreement between them is something to verify during an upgrade.

To deal with this, the Version Drift page supplies an upgrade checklist of five steps:

1. Compare the wrapper's version metadata and changelog with the actual package content.
2. Re-validate API enum names and helper method signatures.
3. Re-test the lifecycle.
4. Re-check event constants and error handling mappings.
5. Re-run smoke tests for the features the app uses.

The opening step concerns what the wrapper says about itself. Version metadata and a changelog describe a release, while the package content is what was actually delivered, and the checklist starts by setting the description beside the delivery before any API or runtime checks are made.

The third step is the lifecycle test, which follows a session from start to finish in a fixed sequence: init -> join -> media -> leave -> cleanup. That run covers setup, joining, media use, departure and cleanup, and it sits in the middle of the checklist, after the API names have been re-validated and before the event constants are re-checked.